**Q: We use several seat tiers, but the Claude for Government setup wizard gives me just one seat-count box. Is something broken? And are the spend caps I enter here final?**

Nothing is broken. The Seats and spend caps step of the tenant setup wizard lets you give each organization seats and, optionally, a spend cap, but it shows a seat-count field only for the first seat tier. (Seat tiers set each person's spend limits.) For per-tier control, use the full **Seats** page after setup.

The caps aren't final either. You can adjust them later from the tenant **Billing** page.